**The `self_hosted` environment**

`self_hosted` is the kind of environment you create to move Claude Managed Agents (beta) from a cloud environment, where Anthropic runs the sandbox, to a sandbox on your own infrastructure. The existing agent stays as it is. After creating the `self_hosted` environment, you reference its ID in new sessions and in new deployments.